Two colleagues at a procurement-software company are onboarding a customer in the Claude Console. One can't find the control for flagging the customer as qualifying for Anthropic's safeguards program. The other opens the **Programs** page and sees no way to begin configuring anything.

These are separate missing controls for Enterprise Frontier Safeguards (EFS), and each has its own fix.

When **EFS eligible** is missing, the first colleague should check two things: that he has the Organization Admin role, and that his organization accepted the EFS terms. If both are true and the control is absent, the next step is to ask the Anthropic account team.

When **Configure** is missing on the **Programs** page, the second colleague should check their access to EFS.